**What an ELA lesson assumes when the teacher says nothing**

A length of 45–60 minutes (K–2: allow 45), universal access design and the CCSS framework are assumed without comment when a teacher gives no other direction, although a state detected in the conversation replaces CCSS with its own framework. Only four gaps justify a question. Grade level ranks first, then topic or text, then the K–2 lesson type when the standard leaves it unclear, and finally the state when it cannot be inferred. All other details are inferred. These rules are Claude's instructions in the English language arts reference of `k12-lesson-plan-creation`, a Claude for Teachers skill.